Prices from competing shops flow into a monitoring agent whose output feeds a dashboard, so its requests are tightly constrained. When the developer clones one of them and asks the Claude API to summarize the history, the call is rejected.

On-demand compaction (beta `compact-2026-09-04`) keeps the conversation's model, `system`, `tools` and `thinking` settings, but three settings have to be left off the compaction request:

- `output_config.format`
- `stop_sequences`
- a `tool_choice` of type `any` or `tool`

Any one of them makes the API reject the request, so removing only the output format is not enough if the clone still forces a tool. The tool definitions themselves remain in `tools`.

The cloning function should therefore remove those three, add `"compaction": {"type": "summarize"}` with a `max_tokens` of 16,000 or more, and send the beta header.